**Q: We run Claude Code self-hosted runners without the autoscaling orchestrator. I thought queue metrics only came from the orchestrator. Can I still alert on wait times?**

You can. On v2.1.346 or later, the runner exposes `claude_code_self_hosted_runner_session_queue_wait_seconds`, a Prometheus histogram of how many seconds each session waited in the environment's queue before a poll assigned it to that runner. It's intended for queue-time alerting when you have no orchestrator.

Keep one limit in mind: sessions that are still waiting aren't sampled. A session sitting in the queue right now doesn't show up in the histogram until it has been assigned. Self-hosted environments are in public beta on Team and Enterprise plans.